Ayumi Venter, a freelance event planner, noticed that Claude's answers had started to look different: a recipe she requested for a client dinner came laid out with ingredients and steps, and a weather question returned a visual. She wondered whether the interactive charts she had also seen were a separate thing. Anthropic's March 12, 2026 post describes Claude's in-line visualizations as part of a broader set of improvements to Claude's responses. Earlier in 2026, Claude began using purpose-designed formats for some topics, with recipes and weather as the named examples. The same post notes that users can interact directly with apps like Figma, Canva and Slack within their discussions with Claude.